**I've shipped a few Claude Code plugins and already keep MCP server tokens in environment variables. What else does the plugin-dev toolkit ask of token handling over the longer run?**

Three more practices appear in the token management list of the server types reference, part of the plugin-dev toolkit's mcp-integration skill. Plugin developers are advised to rotate tokens regularly, to implement token refresh, and to document the scopes that the tokens require. The advice on rotation says only "regularly" and names no interval. These three sit alongside the two items you already follow, which are never hardcoding tokens and supplying them through environment variables. Secure token storage is recommended too, under the reference's network security heading.